**Execute Tool in MCP Inspector version 2**

Execute Tool is the button that runs a selected tool in version 2 of the MCP Inspector, the browser-based testing tool in the Python SDK for the Model Context Protocol (MCP). Testing a document reading tool goes like this:

1. In the Tools tab, select `read_doc_contents`.
2. Enter a document ID such as "deposition.md" in the `doc_id` field.
3. Click Execute Tool.
4. Check the results for success and the expected output.